The Zoom Auto Dialer API is served from the base URL `https://api.zoom.us/v2`. Its canonical OpenAPI JSON is published at https://developers.zoom.us/api-hub/auto-dialer/methods/endpoints.json. The Auto Dialer reference in the Zoom plugin for Claude (`references/auto-dialer.md`, in the rest-api skill) names both addresses and states that the endpoint methods and paths it lists are generated from the `paths` object of the official Zoom API Hub.